**Q: Someone in a forum claimed that only the top-level `system` field qualifies for ZDR, and that system messages added later in a chat don't. True?**

That claim is wrong. Mid-conversation system messages, the `role: "system"` entries that you append to `messages` in Claude's Messages API, are eligible for zero data retention (ZDR). The eligibility has a condition: restrictions apply to Covered Models, so it should not be read as unconditional for every model that supports the feature. The messages travel the standard inference path, and nothing is stored server-side after the response. Whether you can send them at all is a separate matter, since they are available only on select models and the list differs by platform.